**Adding hook output to a compacted Claude Code context**

Text that a hook added earlier in a Claude Code session gets folded into the summary when the conversation is compacted, like any other part of the history. To have hook output placed into the context that results from compaction, a hook has to run at that moment. Claude Code does this for SessionStart hooks that match the `compact` source.